**SEP-1330: Elicitation Enum Schema Improvements**

SEP-1330, titled Elicitation Enum Schema Improvements, is a Model Context Protocol (MCP) proposal to deprecate the non-standard `enumNames` property and use patterns compliant with JSON Schema 2020-12 instead. It is described this way in SEP-1613, the MCP proposal created 2025-10-06, which lists SEP-1330 as related work. SEP-1613 says that establishing 2020-12 as the default dialect for MCP embedded schemas directly enables the SEP-1330 work.